**Getting outlines from Claude instead of a draft**

To receive questions and outlines from Claude before any prose, follow your description of the memo with this instruction: "Don't draft it. First ask me up to three questions about what I want to say, one at a time. Then propose two different structures, each as a short outline, and tell me what each one emphasizes." You should get two outlines after answering. Choose one and say what you would alter. The wording comes from the writing exercise in Claude Academy's AI Fluency for Scientists (beta).